`match ($event->type)` routes events inside a PHP loop that tails a Claude Managed Agents stream. Its `'agent.message'` arm passes `$event->content` to `array_walk` with a callback that prints `$block->text` for blocks of type `text` and skips the rest. The `default => null` arm covers every other event type, so the output consists of the agent's replies.

```php
foreach ($stream as $event) {
    match ($event->type) {
        'agent.message' => array_walk(
            $event->content,
            static fn($block) => $block->type === 'text' ? print($block->text) : null,
        ),
        default => null,
    };
}
```